The provisioning ticket for a new client of a marina-booking assistant lists two tasks: "make their record" and "flag them as qualified." The developer is hunting for a second endpoint.

With Enterprise Frontier Safeguards (EFS, beta) on Claude Models on Google Cloud (Google managed), one Python call handles both for a new end customer. It creates the user profile, whose ID identifies that customer on requests, and marks it as eligible. The call uses the `platform-efs-attestation-2026-11-05` beta and carries an `efs_edc_20261119` attestation of type `list`, which names the Anthropic eligibility list that the client was matched against. `workspace_id` is the platform's default workspace.

```python
import anthropic

workspace_id = "wrkspc_01JwQvzr7rXLA5AGx3HKfFUJ"
client = anthropic.Anthropic()

profile = client.beta.user_profiles.create(
    name="Bluewater Marina",
    policy_attestations={
        "efs_edc_20261119": {
            "type": "list",
            "eligibility_list_id": "elst_011CZkZEw1jJdr7oATSiWoB2",
        },
    },
    workspace_id=workspace_id,
    betas=["platform-efs-attestation-2026-11-05"],
)

print(profile.id)
```

A customer who already has a profile gets marked as eligible instead of receiving a new one.